Imagine uploading a spreadsheet to Claude, asking for a summary, and then sharing the chat. Anyone with the link can read the request and Claude's summary, since the conversation and Claude's responses are visible. They don't receive the spreadsheet. This is how Claude's chat sharing treats attached files: the file stays private and is excluded from the shared snapshot.